**"Investigate a production incident" with Claude Code**

"Investigate a production incident" is a Claude Code prompt library entry that gives Claude Code a symptom and a list of things to examine, then asks for a diagnosis:

```text
the checkout endpoint started returning 500s an hour ago. check the logs, recent deploys, and config changes, then tell me the most likely cause
```

The symptom is 500s from the checkout endpoint, starting an hour ago. The places to look are logs, recent deploys, and config changes. Replace those details with your own incident's.